Two apps, one company, different behavior: at a board-game rules explainer, uploading artwork to the unreleased app stuck instantly, while the same upload on the launched app opened a dialog box. Both use Linked billing, the beta Claude Platform OAuth feature that charges customers' linked organizations for requests billed to them.

Status decides it. In **Testing**, **In review**, or **Not approved**, a logo change saves at the moment the file is uploaded or removed on the **Appearance** tab, with no confirmation.

On a live app, uploading or removing the logo brings up a dialog in the Claude Console. Clicking **Send to review** applies the change, and canceling leaves the existing logo as it was. Sending it limits new connections to test users until Anthropic approves, though customers see the new logo right away. Organizations with invoiced billing are the exception, as no change of theirs starts a review.